**A control's result changed, but my SIEM holds no matching activity. Can a rule treat that gap as suspicious?**

*In other systems I write "missing log" detections all the time, so I assumed the same works here.*

For Security posture it doesn't. Write rules that fire on an activity you stored from the Claude Compliance API Activity Feed, never on the absence of one. A gap in your security information and event management (SIEM) data has two ordinary explanations: the activity may be late, or the change may be one that the Activity Feed does not record. A rule can't conclude anything from silence. If your goal is to reconcile the two views, handle it as a separate check that compares your stored Security posture activities with the current results.